Which signals matter most depends on where an account stands. Intent signals come first when the account is still a prospect, conversion signals take over when it is on a trial, and expansion and churn-risk signals are the ones to watch at a mature customer. Reading signals against account stage in this way is the fourth principle in signals-guide.md, the interpretation guide that the Common Room plugin includes with its account-research skill.